An interactive fiction app lets players rewrite an earlier move, then resends the whole altered conversation, including the model's saved reasoning. This went through on Claude Fable 5.1. The studio now plans to adopt Claude Fable 5.2 and also to replay saved games under a partner company's unrelated account.

Both plans touch thinking blocks, the parts of a response that carry the model's reasoning. Editing earlier turns invalidates them. On Claude Fable 5.1, edited history might or might not get a 400. On Claude Fable 5.2 (`claude-fable-5-2`), the history-editing check is enforced for every account, which is a breaking change, so the studio should stop sending thinking blocks with rewritten earlier turns.

The partner plan has a separate limit: Claude Fable 5.2's thinking blocks work only in the account that produced them or in one linked to it.